**Questions from a new administrator about Compliance API coverage**

**We enabled the Compliance API for the first time last month. Can I see last year's logins in the Activity Feed?**
No. The Activity Feed, which logs organization events, begins at first enablement and is not backfilled. Its retention is 6 years, but only recorded activity is retained. You may still find older Access Transparency events if your organization is enrolled in Access Transparency, since those are recorded even when the Compliance API is off.

**How fresh is the feed?**
An event becomes queryable within 1 minute after it happens.

**Our developers call the Claude API with API keys. Can I read their prompts?**
Not through the Compliance API, apart from a flagged message that the Safety Cases API returns. Those workloads, like Claude Console workloads, contribute administrative and resource events to the feed. The endpoints that return content and session transcripts cover Claude Enterprise only.

**We already collect OpenTelemetry (OTEL) logs from Cowork and Claude Code. Does that replace session transcripts?**
The two serve different needs. With OTEL, per-event telemetry streams to your own infrastructure while activity is occurring. With the Compliance API, you fetch retained per-session transcripts from Anthropic later. Prompts and responses can be captured by OTEL, yet Anthropic's recommended route to Cowork and Claude Code session content is the Compliance API.

**Can I line up the two data sets?**
Yes. Join them on the organization and user identifiers that OTEL events and Compliance API records have in common.